An IT administrator at a veterinary clinic answered an Anthropic survey. Reading the terms afterward, he wants to know on what grounds his answers can be processed to deliver extras that nobody is required to use.

The Supplemental Anthropic Interviewer Privacy Policy covers this as one of its purposes: to provide, maintain and facilitate optional services and features that enhance platform functionality and user experience. The data involved is Study Participation Data, the name for responses, associated account data and related metadata collected in Anthropic research studies, surveys, or interviews. Two legal bases are listed. The first is consent, where requested at the point of collection. The second is legitimate interests, which Anthropic explains as its own and its users' interest in expanding product features and delivering additional services that enhance functionality and user experience.